**Where should an AI model sit in our alert queue, and how much access does it need?**

At the front, according to Anthropic's Zero Trust for AI agents guide. It recommends that every inbound security alert receive an automated first-pass investigation before any human sees it. The triage agent it describes has read-only access to the SIEM, the system that holds the underlying security data behind the alerts, plus a well-scoped set of query tools. With that access, the agent can point analysts toward the alerts that most need human judgement.